On Monday, a new hire at a knitting-pattern marketplace is told to let designers log in using their Claude accounts. He wants to send his lead a single request for everything he lacks.

Signing in with Claude, a beta feature, starts with an OAuth app, and these prerequisites belong in his message:

* A Claude Console organization on the first-party Claude API (`api.anthropic.com`). A claude.ai organization cannot hold the app.
* The Admin role in that Console organization.
* A way to authenticate as the app, because the marketplace has a back end, a server that the company runs. That is either a client secret created in the Console or a signed JWT from an identity provider such as AWS, Google Cloud, or Kubernetes.

The third item applies only to apps with a back end.